**Q: I keep seeing two similar "remote control" entries for Claude Code in our settings history. Is one a duplicate I can drop?**

Keep both, because they record different settings. The Compliance API's `GET /v1/compliance/activities` reports organization settings changes as `ClaudeOrganizationSettingsUpdated` activities, and the `updates` array of such an activity defines two remote control entries:

- `"claude_code_remote_control_enabled"` records a change to the Claude Code remote control setting itself.
- `"claude_code_remote_control_default_enabled"` records a change to the remote control auto-enable default.

The two objects have the same shape: `current_value` and `previous_value` are each an optional boolean or null. Only the `type` field tells them apart, so compare the whole string. A prefix match on `claude_code_remote_control` would merge the setting with its auto-enable default.